**Claude 4.6 and Claude 4.7 as migration thresholds**

Claude 4.6 and Claude 4.7 each mark a point where Claude API code must change during a migration.

- **From Claude 4.6:** move from extended thinking to adaptive thinking, control thinking depth with effort, and stop prefilling the last assistant turn. Prefill there is also unsupported on Claude Mythos Preview.
- **From Claude 4.7:** `budget_tokens` returns a 400 error. The setting is spelled `budgetTokens` in Java and PHP and `BudgetTokens` in C# and Go.